If you want Claude Code to stop and get your permission whenever an edit or a command is risky, the permission mode to use is the one named default. It differs from plan mode, where Claude proposes and you approve before anything changes, and from acceptEdits, where file edits go through unasked. Shift+Tab switches among these modes, which govern how freely Claude acts.